**Glossary: five terms for working with the Claude Files API**

**Files API.** The part of Claude Platform that stores a file once and returns a unique `file_id`, so later requests can point to the file without sending its content again. It also lists, retrieves and deletes files, and downloads files created by skills or the code execution tool.

**`/v1/files`.** The endpoint to which the Files API's data handling terms apply. Those terms give it a status under two headings, zero data retention and HIPAA, and both read "Not eligible".

**Retention.** How long a stored file persists. A file in the Files API remains until it is explicitly deleted or until the expiration configured for it arrives. This rule is the detail attached to the "Not eligible" status for zero data retention (ZDR).

**HIPAA status.** The second data handling heading for the Files API. Its value is "Not eligible", with no further detail attached, so a developer who needs HIPAA coverage cannot get it for `/v1/files`.

**Messages API.** One of the two APIs that consume stored files; Managed Agents is the other. A Messages request names the `file_id` in a `document`, `image` or `container_upload` block. It is the only API through which the Files API is Available on all four platforms: the Claude API, Claude Platform on AWS, Claude Models on Google Cloud (Anthropic managed), and Microsoft Foundry (hosted on Anthropic). On each of them the availability covers all models, although referencing a particular file still requires a model that supports that file type.